**Newcomer here. Which Claude API features sit behind the shell access and the on/off notices in the orchestration mode example? Are they custom inventions?**

Both are documented platform features. Shell access comes from the Anthropic-defined bash tool, which the example runs locally on your machine with no sandbox, so use only a directory and environment you are comfortable exposing.

The notices, called mode reminders, are mid-conversation system messages: entries with the `system` role placed in the message list after a user turn. The Python example queues the entry notice like this:

```python
due.append({"role": "system", "content": MODE_ENTER})
```

The periodic refresher and the exit notice use the same mechanism, and the top-level `system` field never changes. Check that your model and platform support mid-conversation system messages before relying on them.